Test logs from Mateo's project are long, so he trims them before Claude reads them. He assumed that if the trimming code broke, Claude would get nothing. It read the whole log.

The trimmer is a `PostToolUse` hook in the Claude Agent SDK, a callback that runs after a tool call succeeds and can replace the output through `updatedToolOutput`. Its matcher sets `on_failure="block"` (Python Agent SDK v0.2.177 or later; `onFailure: "block"` in TypeScript Agent SDK v0.3.317 or later). On `PostToolUse` the tool has already run, so there is no call left to stop. Claude receives the failure as feedback and still reads the tool's original output.

A timeout is quieter. After a `PostToolUse` callback exceeds its timeout, Claude reads the original output with no failure feedback at all.